**Two of my Claude Tag credentials match the same URL. Which one wins, and should I add an allow entry too?**

*I have a wildcard credential and a narrower one, and I was going to add an allow entry for the same requests just to be safe.*

When more than one credential matches Claude's request, Claude Tag sends whichever comes first in its order of precedence. If the matching credentials sit at the same level of that order, you have no way to pick between them.

Skip the allow entry. When a credential and an allow entry both match, the request can lose its credential in some channels, so avoid creating an allow entry for requests that a credential already handles. The Claude Tag API (beta, Claude Enterprise organizations only) accepts both kinds of overlap, so no error warns you about them.